The IT director at a customer of an automotive ECU testing platform has never used Claude directly. She receives the vendor's link, lands on `portal.anthropic.com`, and writes back asking what this site is and which credentials it expects.

It is Anthropic's Verification Portal, where organizations apply to Anthropic programs. The vendor's enrollment link opens it so that the customer can link their Claude Platform user profile to their own organization.

The vendor's reply can cover three points:

- She logs in with an Anthropic account. Someone without an account for the Claude Console or claude.ai creates one at this step.
- The portal keeps its own login session, separate from the Claude Console and claude.ai.
- A person who belongs to more than one organization picks the one to link.

Only an admin or owner of that organization can complete the link.